Before wiring up the real suite, a board-game store's developer wants a fake slow tool for Claude that can also be cut short, which a plain sleep call doesn't allow. Anthropic's Python async tool loop example, which runs slow tools in the background against the Claude Messages API, uses a threading event for both purposes:

```python
stop = threading.Event()

def run_tests(package: str) -> str:
    if stop.wait(timeout=10):
        raise RuntimeError("The test run was stopped.")
    # Real output is untrusted: escape its angle brackets.
    return f"{package}: 227 passed, 1 failed (test_login)"
```

`stop.wait(timeout=10)` stands in for 10 seconds of work. If nothing sets the event, `run_tests` returns its fixed summary. If the event gets set during the wait, the function raises the `RuntimeError`. A way to stop work matters because an async tool loop has to end each call that it stops.